**Sharing one cache entry across users and machines**

For Claude Agent SDK sessions on different machines to share a cached system prompt, that prompt has to be the same everywhere. With the `claude_code` preset, this is done by sending the per-user context in the first user message, so the system prompt holds nothing but the static preset and any `append` text. The cost is that Claude's adherence to auto memory guidance may become less consistent. The switch belongs in the preset object and does nothing for custom prompts: `excludeDynamicSections: true` in TypeScript (SDK v0.2.98 or later), or `"exclude_dynamic_sections": True` in Python (SDK v0.1.58 or later).

```python
system_prompt={
    "type": "preset",
    "preset": "claude_code",
    "exclude_dynamic_sections": True,
}
```